**Files deleted by a server that isn't production**

Production files can vanish without any production server touching them. It happens when a second self-hosted Claude Managed Agents server, started from a copy of the same database for staging or another purpose, can reach the same storage, because such a server can delete what is kept there. To prevent it, let only the owning deployment access the file store, which is the bucket or directory behind the Files API (preview).